**Undo in the Claude Code `/rewind` menu**

The `/rewind` menu in Claude Code gained an undo in version 2.1.361, released on January 6, 2027. Used right after a rewind, the undo can bring back both the messages and the files that were rewound. The timing matters: the release described this option as working immediately after the rewind.

```
/rewind
```